**Handling `anthropic:unknown` in tag reports**

Any value beginning with `anthropic:unknown` in a Usage and Cost Analytics API report with chat and session tags falls outside the values defined for the tag, so it shouldn't be read as one of the organization's cost codes. A related case is cost that has no tag value at all, which occurs even for members who tag every piece of their work. These reports are in beta for eligible Claude Enterprise organizations.